**A hook that never fires for a plugin's MCP tool**

A Claude Code hook with the matcher below will never trigger if `database-tools` is a Model Context Protocol (MCP) server bundled in a plugin:

```
mcp__database-tools__.*
```

The pattern uses only the server key and omits the plugin portion of the tool's name. The same care applies to a subagent's `tools` field, a skill's `allowed-tools` list and permission rules. All of them reference such a tool by its complete name, `mcp__plugin_<plugin-name>_<server-name>__<tool-name>`, for example `mcp__plugin_my-plugin_database-tools__query`.